**`paymentToInternalAccounts` in TRES**

`paymentToInternalAccounts` is a TRES query that maps wallet to asset on the TRES side, and it is useful for payout workflows. The `tres-invoice-bill-matching` skill in the TRES Finance plugin for Claude Code warns that it is not where `depositAccountId` comes from when calling `matchApAr`, the mutation that links a sub-transaction to an ERP invoice or bill. The skill tells Claude not to reach for it at that step, since the deposit account is an ERP integration account.